**What to do with a leftover certificate authority**

*We have a CA on our Claude Enterprise MCP tunnel that nothing uses anymore. Can I get rid of it, or do I just wait for it to expire?*

Revoke it. A certificate authority (CA) signs the server certificate that identifies your proxy to Anthropic, and revoking an unused one is among the [setup repairs](https://platform.claude.com/docs/en/agents-and-tools/mcp-tunnels/claude-enterprise/repairs) for MCP tunnels in Claude Enterprise.

Waiting won't free the slot. A tunnel holds at most 2 CAs, and an expired CA still counts until it's revoked. A CA that the setup component creates also lasts 5 years. The credential that lets the setup component add, view, and revoke a tunnel's CAs is the setup token, which an Owner or Primary Owner creates in claude.ai.